**I'm new to Claude Managed Agents (beta). When my agent kicks off a dynamic workflow run, what do I learn about it up front? I'd love to show a title in my dashboard.**

Read the `workflow_run.created` event on the multiagent session's primary thread stream. It gives you four things:

- `workflow_run_id`, the run's identifier, which begins with `wrun_`
- `name`, which the model writes or the server assigns
- `description`, which is `null` if the workflow supplies none
- `phases`, the phases the workflow declares

Use `name` as your dashboard title, and handle a `null` description before rendering a subtitle. A status event comes after `workflow_run.created`, so take the run's state from that later event. Store the `workflow_run_id` to tie the run's later events to the same dashboard row.